Buried in a string literal on line 400 of a Rust file is the system prompt for the Claude agent that writes a furniture retailer's product listings. The copy editor who wants to adjust it can't find it, and the developer would like the agent's definition to live somewhere other than the application's source.

For Claude Managed Agents (beta), the recommended setup does exactly that. Agents and environments are defined as files, the files are kept in version control, and the command `ant apply` syncs them. This route is preferred over calling `client.beta().agents().create(...)` and `client.beta().environments().create(...)` from application code. Since agents are persistent, the Rust service then only needs to refer to the agent by its ID. Creating these resources in code remains possible when it can't be avoided, in which case the calls belong in setup and the IDs get stored.